**Which tools in the Razorpay plugin for Claude deal with settlements, including instant ones and reconciliation?**

Five tools on the Razorpay listing in the Claude marketplace concern settlements. Two carry the plain settlement name: `fetch_settlement_with_id` and `fetch_all_settlements`. Another two name instant settlements in the same pattern: `fetch_instant_settlement_with_id` and `fetch_all_instant_settlements`. The fifth is `fetch_settlement_recon_details`, where "recon" echoes the word reconciliation. The listing's description says merchants can query settlements through natural conversation with Claude and can generate settlement reconciliation reports without leaving their AI workflow. It also says the plugin helps merchants reconcile transactions faster.